A diligence analyst faces several years of filings, an archive of transcripts, and a folder of deal documents. Her question is whether an AI model can reason across all of it at once, since her conclusions depend on connecting material from many files.

Rogo, a finance AI platform that had integrated Claude Opus 4.7 and Claude Sonnet 4.6, cared about the same thing. Its Head of Product, Strib Walker, told Anthropic that two things drew Rogo to Claude, and the first was long-context reasoning over the documents finance lives in. He listed data rooms, multi-year filing sets, transcript archives, and internal research libraries. His reason: "Reasoning effectively over a fully utilized context window is exactly what diligence and deep research demand." The context window is the material a model works with at one time. The second draw, which he said most directly tipped the decision, was artifact creation.